# Timeline: one channel's agent at a Claude Tag gateway

This sequence follows an agent through the sample gateway in anthropics/claude-tag-wif-gateway-sample, where `config.yaml` maps a token's subject (the identifier of one agent) to a principal and its services.

**Before the first call.** In Claude Tag admin settings, the **Connect a gateway** dialog gives the administrator the **Subject prefix**, `wimse://identity.anthropic.com/org/<YOUR_ORG_ID>/agent/`, and the **Control subject** used by the connection check. The agent's own `cagt_` ID is not listed in the console.

**First call.** With no mapping for the agent, the gateway returns 403 and writes the full subject to its authorization log.

**Pinning.** The administrator confirms that the subject starts with the Subject prefix and adds it under `principals`.

**An organization entry is added.** An `organization_principals` entry now covers the organization's other agents. The pinned agent keeps its own services, because exact pins take precedence over the organization entry, which in turn takes precedence over `channel_principals`.

**The channel is deleted and recreated.** A Claude Tag agent's identity is bound to its channel, so a new agent with a new subject now exists, even if the channel name is unchanged. The old pin stops matching, and nothing else warns of it. An organization mapping keeps working through the change.

**Repair.** On a gateway that relies on pins alone, the recreated channel's first request appears in the authorization log as `unmapped_subject`. The administrator reads the new subject from the log, checks it against the Subject prefix and updates `config.yaml`.